A backend developer at a language school built a lookup that maps each Zoom error number to a single explanation. Now it reports bad JSON when a class meeting is simply missing.

Her lookup fails because the number alone is ambiguous. In the table of Zoom error codes in the Zoom plugin, a partner-built plugin in Anthropic's knowledge-work-plugins repository, the same code appears under different HTTP statuses:

- Code `300` with HTTP 400 is an invalid request, caused by bad JSON or a validation error.
- Code `300` with HTTP 404 means meeting not found, caused by an invalid meetingId.
- Code `200` with HTTP 401 means invalid credentials, caused by an incorrect OAuth token.
- Code `200` with HTTP 429 means the rate limit was exceeded.

The fixes differ as well: check the body structure, verify the meeting exists, refresh the access token, or implement rate limiting. Her lookup needs both the HTTP status and the code.